An independent evaluator named Tomás ran Claude through a web-research benchmark with the simple tool loop he uses for short chat tests, and his score landed below the published result. Before he reports a discrepancy, he should inspect his harness, the loop and request settings that drive the model. Harness configuration is a common reason third-party evaluations of Claude's agentic search come in lower.

The cause is task length. A handful of Messages API parameters that don't matter for short conversations become critical once an agent runs 30+ tool calls across hundreds of thousands of tokens. A Claude Cookbook notebook published on June 25, 2026 walks through each parameter, covering programmatic tool calling, thinking, effort, task budgets, and server-side compaction. Tomás can compare his setup against that notebook before rerunning DeepSearchQA or BrowseComp on the Messages API.